Someone running a whole contest's worth of problems through Claude is watching the cost and asks why every proof should get the full number of checkers when the result is already settled. The math-olympiad skill in Anthropic's claude-plugins-official repository addresses this with a "pigeonhole exit."

The skill's verifiers, agents that attack a candidate proof, vote under an asymmetric rule: four are needed to confirm a proof and two to refute it. The pigeonhole exit means Claude stops launching verifiers once the outcome is decided. If the first two verifiers both refute a proof, the threshold is met and no more are started. The same holds once four have confirmed. The skill says this saves about 30% of verification cost on clear cases.